**I've been telling my team that Claude Code never loads a skill's full text until someone invokes it. Is there an exception?**

There is one. Your rule is correct for a regular Claude Code session: skill descriptions are loaded into context so Claude knows which skills are available, and the full content of a skill loads only on invocation. (A skill marked `disable-model-invocation: true` doesn't have its description in context either.) Subagents with preloaded skills work differently. For them, the full skill content is injected at startup instead of waiting for an invocation. So a preloaded skill's complete instructions are in that subagent's context from the moment it starts.